A product marketer has a launch tomorrow and wants her social post to match the company's guidelines on the first draft, with no rewrite afterward. Brand Voice Enforcement, part of Tribe AI's Brand Voice plugin for Claude Cowork, writes content against the brand guidelines from the start. It covers material such as sales emails, proposals, marketing pages and press releases. She types the command and puts her request directly after it:

```
/brand-voice:enforce-voice Write a LinkedIn post announcing our new feature
```

The plugin's README claims that tone drift and positioning gaps get caught before they reach a prospect or investor, which is the reason for applying the guidelines while the content is being written.